**We blocked a site, yet an employee typed its address into the Browser pane and it opened. Is the policy failing?**

It's working as intended. The built-in browser's site policy in Claude Desktop on third-party (3P) limits Claude and leaves the user free to enter a blocked address and view the page. When that happens, the pane displays the banner "This site is blocked by your organization's policy", and Claude's tools are off for that page. The page may look incomplete if `builtinBrowserDefaultDomainPolicy` is `block`, because its frames load only from the page's own site and from sites that the policy allows.